**Labeling an empty reply mode column in a Claude Tag inventory**

A spreadsheet export of Slack workspaces and channels from the Claude Tag API (beta, Claude Enterprise organizations only) will have rows where `reply_mode` is `null`. The setting describes how Claude takes part in a channel. Filling every blank with "automatic" would be wrong, so label rows by kind.

*Workspace rows: "not applicable."* A workspace never stores a reply mode, so its JSON always holds `null`. Don't offer an edit control on these rows, because any non-`null` value sent to a workspace returns `400`.

*Channels that can't store a mode: "set in Slack."* Some channels are unable to hold a reply mode, a group that can include a channel stored under an Enterprise Grid's ID. They keep the mode that people choose in Slack, and the API returns `400` for a non-`null` value sent to them.

*Other channels with `null`: "not stored."* In a read of the values that apply after inheritance, the setting's source is the built-in default:

```json
{"type": "default"}
```

Claude falls back to `automatic` in such a channel only when two things are true. Nobody chose a mode in Slack that went unstored, and nobody attached the channel to an on-call setup ahead of Claude's first use.

*On-call channels deserve a note.* A channel attached to an on-call setup before Claude was first used there can begin at `always_awake`. In that mode Claude reads and replies as under `automatic`, but it doesn't stop reading the channel by its own decision. The person who attached the channel is free to switch to another mode, so the note should say "can start at `always_awake`" and not assert the current behavior.